**Q: I cut the text out of the message carrying my async tool's late result and pasted it into a new `user` message just above. Identical error from the Claude Messages API. Why didn't that count as a fix?**

From the API's side, the order never changed. The Messages API merges consecutive `user` messages, so your new message and the one below it become a single message in which the text still precedes the late result (a `tool_result` sent after the call's first `status: "running"` result). That is exactly what `` `tool_result` blocks must come before other content `` rejects. Move the text downward instead, so that it follows the results, or remove it if Claude doesn't need it.